# How to add or edit a cloud environment at claude.ai/code

A cloud environment holds the settings under which a Claude Code cloud session runs. You add, edit, and archive environments from the environment selector on the new-session screen, which you reach by completing web onboarding.

1. **Open the selector.** It is the first control in the row beneath the message box. Do this before sending the session's first message, because the selector is shown only until then.
2. **Find the list.** If the message box sits in the middle of the window, open the **Environments** submenu; to locate Default, type its name into the search field at the top of the first menu. If the message box is anywhere else, look under the **Cloud** heading and select the **More** row to reveal the rest of a long list.
3. **Open a dialog.** Select **New environment** to add one. To edit one, hover over its row and select the settings icon on the right.
4. **Change settings.** For a new environment or one of your own, select the **Network access**, **Setup script**, or **Environment variables** row.
5. **Save.** Use **Add environment** for a new one, which your new session then uses, or **Save changes** for an existing one.

What you create is personal to your account. Shared environments made by an Owner are listed in the same selector.

For a cloud session of your own that is already running, open the **⋯** menu after the session title at the top and select **Edit environment**.